**How to compact a tool runner's conversation at a token threshold (Anthropic Python SDK, beta)**

This procedure makes a `client.beta.messages.tool_runner()` loop summarize its own history once the input grows large. It relies on the `compact-2026-09-04` beta, in which a request with the `compaction` param returns one `compaction` block that replaces the messages it summarizes.

1. Pass `betas=["compact-2026-09-04"]` when you create the runner. The runner will not add the beta for you.
2. Do not set the `compaction` param on the runner. It can't be set there, since every request in the loop would then compact again.
3. Check `context_management`. If it contains a `compact_*` edit, `compact_before_next_turn()` raises.
4. Inside the loop, compare `message.usage.input_tokens` with your limit and call `runner.compact_before_next_turn()`.

Here `client` is your SDK client and `search_docs` is a function decorated with `@beta_tool`:

```py
runner = client.beta.messages.tool_runner(
    max_tokens=1024,
    model="claude-sonnet-5-6",
    betas=["compact-2026-09-04"],
    tools=[search_docs],
    messages=[{"role": "user", "content": "Find every page that mentions rate limits."}],
)
for message in runner:
    if message.usage.input_tokens > 100_000:
        runner.compact_before_next_turn()
```

No guard against double compaction is needed. The compaction response is yielded through the same loop, and a call to the method while that message is being handled does nothing.

To steer the summary, hand the method the config that the `compaction` param of `messages.create()` accepts:

```py
runner.compact_before_next_turn({"type": "summarize", "instructions": "Keep the page URLs found so far."})
```

Only one compaction is pending at a time. A second call made before it runs replaces the first.